**Q: My skill loads fine, but how do I check that it actually does the job properly? Is there a recommended shape for those tests?**

Those are functional tests in the vocabulary of Anthropic's Complete Guide to Building Skills for Claude, and their goal is to verify that a skill produces correct outputs. They check four things: valid outputs are generated, API calls succeed, error handling works, and edge cases are covered. The guide writes its sample test, for a ProjectHub skill, in a Given/When/Then format that states the inputs, the action and the expected results:

```
Test: Create project with 5 tasks
Given: Project name "Q4 Planning", 5 task descriptions
When: Skill executes workflow
Then:
  - Project created in ProjectHub
  - 5 tasks created with correct properties
  - All tasks linked to project
  - No API errors
```